Editing a website after it has been generated can happen in two ways, according to one Claude marketplace listing: through the user's own AI agent, or by drag and drop in an editor that has further AI tools. That editor is Wix Harmony. The same listing, which belongs to the Wix plugin for Claude, also says a custom domain can be connected to the site, with everything managed from one place.